# How to create a first custom subagent in Claude Code

A subagent is a specialized assistant that Claude Code runs in its own context window. Each custom one is a Markdown file with YAML frontmatter, which you can write by hand or have Claude write for you.

**1. Describe what you want.** Tell Claude what the subagent does and where to save it:

```text
Create a personal code-improver subagent in ~/.claude/agents/ that scans
files and suggests improvements for readability, performance, and best
practices. It should explain each issue, show the current code, and
provide an improved version. Make it read-only and have it use Sonnet.
```

**2. Check the result.** Open `~/.claude/agents/code-improver.md` and compare the frontmatter with your request. The text under the frontmatter is the system prompt.

```markdown
---
name: code-improver
description: Scans files and suggests improvements for readability, performance, and best practices. Use after writing or modifying code.
tools: Read, Grep, Glob
model: sonnet
---

You are a code improvement specialist. For each issue you find, explain
the problem, show the current code, and provide an improved version.
```

**3. Delegate to it by name.** Type "Use the code-improver agent to suggest improvements in this project". The transcript then shows a tool call row with the subagent's name and a short task description, such as `code-improver(Suggest code improvements)`. When Claude can't find the new subagent, restart Claude Code and ask again.

**4. Decide who gets it.** Where the file sits controls who can use the subagent, while the frontmatter controls what it is able to do. Saved under `~/.claude/agents/`, it is a personal user subagent that works in all your projects. Move it into one project's `.claude/agents/` directory to limit it to that project, and check it into version control there so teammates can use and improve it.